`meeting:read:list_upcoming_meetings`, `meeting:write:sip_dialing` and `meeting:update:participant_rtms_app_status` are Zoom granular OAuth scopes recorded in the scopes reference of the Zoom plugin for Claude. The first goes with listing upcoming meetings, the second with getting a meeting SIP URI with passcode, and the third with updating a participant's Real-Time Media Streams (RTMS) app status. All three also appear with an `:admin` suffix, and none is listed with `:master`.